**Decision Guide: Picking a Command in the Marketing Plugin for Claude**

The Marketing plugin for Claude offers separate slash commands for separate jobs. The situations below point to three of them and to one setting.

**You have a campaign ahead and no plan yet.** Choose `/campaign-plan` when the job is something like an awareness campaign, a lead-gen push or a product launch. Its output is a complete brief that states the objectives and the audience, lays out messaging and channel strategy, and includes a content calendar and success metrics.

**You need to know where you stand against rivals.** Choose `/competitive-brief`. It researches competitors and produces a comparison of positioning and messaging that identifies content gaps, opportunities and threats. Building sales battlecards, which are competitor reference sheets for sales teams, is one intended use, and finding positioning gaps is another.

**You need a series of emails that work together.** Choose `/email-sequence` for onboarding, lead nurture, re-engagement, win-back and similar sequences. It both designs and drafts the sequence, supplying the full copy, the timing, the branching logic, the exit conditions and performance benchmarks.

**You want brand standards applied automatically.** This need is met by configuration and has no command of its own. Users enter their brand voice and style guide in local settings, and the plugin's marketplace listing says that doing so gives automatic enforcement of brand standards.